Anthropic's Life sciences AI adoption index is a page on claude.com aimed at life sciences organizations deciding their next steps with AI. It offers two resources. The first is the AI Adoption Assessment, a questionnaire that shows where an organization stands. The second is a downloadable step-by-step guide to building, piloting and scaling AI in regulated science. The page gives its reason for offering both by saying that "AI is moving faster than most implementation playbooks."